`allowed_hosts` is a setting on a Claude Managed Agents environment that matters for web tools under `limited` networking. Of the environment's `networking` choices, `limited` alone restricts `web_fetch` and `web_search`. When it is in effect, the sites that an enabled web tool needs have to be listed in two places: the environment's `allowed_hosts`, and `allowed_domains`, the setting that restricts the web tools themselves.